Connecting a gateway, AWS role, Google Cloud identity, or authorization server to Claude Tag is followed by a second decision: where Claude should use the connection. That scope is carried by a bundle, the grouping that holds the connection, and every new connection lands in one during setup. The admin picks that bundle, or makes a new one, inside the connect dialog on the **Federated agent access** page.